Someone who wants Claude to open a presentation, change what is already in it, or put new slides into it can make that possible by connecting Google Slides to Claude. The connection comes from a plugin in the Claude marketplace, listed simply under the name Google Slides. Reading, editing and adding slides are the three abilities that its listing puts first.